The "Share skills with groups" update, released in beta for Claude Enterprise on August 13, 2026, widened an existing capability. Projects could already be shared with groups before that date. What the update added was the same option for skills, so that a skill can also be shared with a whole group in a Claude Enterprise organization.